`ModelPreferences` carries an MCP server's preferences for which model the client selects during sampling. Since models differ, some faster but less capable and others more capable but more expensive, it lets a server state priorities along several dimensions. All four fields are optional. The type is deprecated as of Model Context Protocol version 2026-07-28 (SEP-2577).

```ts
interface ModelPreferences {
  hints?: ModelHint[];
  costPriority?: number;
  speedPriority?: number;
  intelligencePriority?: number;
}
```